**Can Claude Code use my shell aliases?**

*I've always assumed automated tools ignore my dotfiles, so I spell out full commands for Claude rather than mentioning my shortcuts. Necessary?*

No. Claude Code sources your shell's startup file, `~/.zshrc` or `~/.bashrc`, and captures the aliases, functions, and shell options it finds there. Commands that Claude runs through the Bash tool use that captured setup, even though separate commands don't share a shell process. An alias like this one in your `~/.zshrc` is available to them:

```bash
alias gs='git status'
```

Keep in mind that Claude Code sources the file in a non-interactive shell.